**`--memory`, `--pids-limit` and `--init` for an agent container**

Three `docker run` options manage resources in a hardened container for Claude Code or an Agent SDK application:

```bash
docker run \
  --memory 2g \
  --pids-limit 600 \
  --init \
  agent-image
```

`--memory 2g` caps memory usage to prevent resource exhaustion. `--pids-limit 600` caps processes and threads, which guards against fork bombs. `--init` reaps zombie processes; without that cleanup, they can use up the process limit and make the agent's shell commands fail.